Move-by-move commentary in a chess analysis app comes from Claude Opus 5, and it often finishes printing after the players have moved on. The developer would like the same model to write more quickly.

Fast mode fits: it runs the same model with a faster inference configuration, delivering up to 2.5x higher output tokens per second at premium pricing. For Claude Opus 5, the first step is a conversation, not code. Access comes by contacting the account manager, because fast mode on this model is a research preview.

The preview is listed only on the Claude API, where it covers the Messages API and Managed Agents. Neither Google Cloud platform nor Microsoft Foundry lists it. With access granted, Messages API requests set `speed: "fast"` and carry the `fast-mode-2026-02-01` beta header, while a Managed Agents agent sets `speed: "fast"` on its model object.